**I've shipped several rounds of changes to my MVP and the numbers barely move. When should I stop tweaking and step back?**

The MVP stage chapter of Anthropic's guide "The Founder's Playbook: Building an AI-Native Startup" sets the threshold at three or more iteration cycles. If you have completed that many without meaningful movement toward your product-market fit benchmarks, the guide recommends using Claude to run a diagnostic before you decide what to do next. Product-market fit here means that a specific, identifiable group of users returns to the product, pays for it, or tells others about it. The guide frames results that don't confirm your starting direction as the MVP stage working as designed, since it exists to surface that information before you over-invest in the wrong answer.